Copies of the same Claude API call sit in three scripts at a used-textbook marketplace, one each for email, the contact form and the mobile app. The developer wants one entry point for labeling tickets.

Deployment of a ticket classification prompt begins with exactly that: a function signature that wraps the call to Claude. Anthropic's Python example for Claude Haiku 5.5 defines `classify_support_request(ticket_contents)`. Its argument is the ticket text as a string, and it returns two values: a one-sentence summary and the intent, which is the category label such as `Order Tracking`. Every script then calls it the same way:

```python
summary, intent = classify_support_request(ticket_contents)
```

One exception changes the design. If the marketplace already has an automation built on traditional machine learning, the wrapper should follow that automation's signature instead of this one.